**My draft ticket says "Google Cloud project link is broken, please fix." Enough for Anthropic to go on?**

Add three details before you send it. A request to your Anthropic account team or Anthropic support about a linked cloud account should contain:

1. Your organization's name.
2. The ID of the cloud account, which in your case is the Google Cloud project.
3. The exact message that you got.

Quote the message word for word instead of summarizing it. The Verification Portal has distinct messages with distinct fixes, such as “Couldn’t verify access”, “Account limit reached”, and “This account is already linked somewhere else”. The same three items apply when the account is an AWS account or an Azure subscription.